The encryption key behind a bakery chain's production-forecast assistant is working again after an afternoon of trouble. A developer prepares to switch the Anthropic alert receivers back on and expects a backlog of notices to pour in. Neither step matches what happens.

With organization webhooks (beta on the Claude API), an outage of the default workspace's customer-managed encryption key leaves the endpoints enabled. Deliveries resume once Anthropic can use the key. Events that couldn't be delivered in the meantime are dropped and never sent later.

The remaining job is to catch up on missed events. Confirm that each endpoint's `state` is `enabled`, then check the resources behind the events you use. For encryption keys, list the keys and validate each one. For customer-owned storage, list the buckets covered by the daily check: respond as to a storage event if `status.healthy` is `false`, and tell your Anthropic account team if `status.last_checked_at` is more than 2 days old.